**Lab exercise: trace a contact record through Claude Haiku 5.5**

This exercise uses structured outputs, which constrains a Claude API response to a JSON schema. The behavior holds for Claude Mythos Preview and all models versioned 5.5 or lower.

The input is a message that gives a name, an email address, an age and a free-text note. The schema:

```json
{
  "type": "object",
  "properties": {
    "notes": { "type": "string" },
    "name": { "type": "string" },
    "email": { "type": "string" },
    "age": { "type": "integer" }
  },
  "required": ["name", "email"],
  "additionalProperties": false
}
```

**Task 1.** In what order are properties written?
In the order listed: `notes`, `name`, `email`, `age`. Being required does not move a property forward.

**Task 2.** Claude Haiku 5.5 begins with `name`. What can it still produce?
Everything except `notes`. An optional property may be skipped, and after a later property has been written there is no way back to it. A possible result:

```json
{
  "name": "John Smith",
  "email": "john@example.com",
  "age": 35
}
```

The note is lost and the request is nonetheless a success.

**Task 3.** Repair the schema in two ways.
First repair: put all four names in `required`, and let `notes` and `age` accept `null` for inputs that lack them. Both then count toward the limit of 16 union-type parameters (`anyOf` or type arrays) per request. Second repair: keep `notes` optional but list it after `name` and `email`.

**Task 4.** How much of the optional-parameter limit does the original use?
Two of 24, for `notes` and `age`, since neither appears in `required`. That total is summed over every JSON output schema and strict tool schema in the request, so four strict tools with six optional parameters apiece would fill all 24 by themselves.